**I use `strict` mode, so a successful response must mean I got the fallback credit. Why bother parsing the usage?**

Because a served request can still carry no credit. In fallback credit (beta), the reasons `reprice_unavailable` and `not_enabled` appear in `strict` mode as well as `best_effort`. Each means Claude served the retry without a credit, and there is nothing in your request to change.

The place to look is the `usage.fallback_credit` object, available with the `fallback-credit-2026-07-01` beta. It describes only the response that it arrives with. When you stream, the object comes twice: once in `message_start` and again in the final `message_delta`. If you tally outcomes, count it once per response.